Kenji just moved his Claude Code setup into a shareable package, and now something odd happens. The hook that he wrote for tool calls fires two times on every call.

The cause is a leftover from packaging the plugin, which is Claude Code's installable bundle of skills, subagents, hooks and MCP server configs. Hooks are the one piece that leaves `settings.json` during packaging: the `hooks` object gets copied into the plugin's `hooks/hooks.json`. Kenji did that correctly, but his original object is still in `settings.json`. A plugin's components run alongside the user's own and hooks stack, so both copies fire.

The fix is the cleanup step. Once the plugin works, Kenji deletes the originals from `.claude` and takes the `hooks` object out of `settings.json`. Each hook keeps running twice until that is done.